**`IMeetingService`: meeting control methods**

`IMeetingService` controls meetings in the Zoom Meeting SDK for Windows. According to the partner-built Zoom plugin in Anthropic's knowledge-work-plugins repository, four of its methods return `SDKError`: `SetEvent(IMeetingServiceEvent*)` sets the meeting callback, `Join(JoinParam&)` joins a meeting, `Start(StartParam&)` starts one, and `Leave(LeaveMeetingCmd)` leaves it. Two further methods report on the meeting. `GetMeetingStatus()` returns a `MeetingStatus`, and `GetMeetingInfo()` returns an `IMeetingInfo*`.